**What the Claude Tag direct message selector lists**

The direct message model selector, found on the Claude app's **Home** tab in Slack when model selection is enabled for the organization, shows only models the organization allows. Family options such as **Opus (latest)** come first, followed by specific versions. Picking a family option makes every new one-to-one direct message conversation start on that family's newest model. Claude Tag requires a Team or Enterprise plan.